Specialized material can be matched with a specialized embedding model when building retrieval for Claude with Voyage AI by MongoDB. Court opinions and other legal text suit `voyage-law-2`, and financial documents suit `voyage-finance-2`; both are optimized for retrieval and retrieval-augmented generation (RAG) in their field, and both appear among the previous-generation models. A software repository, or an agentic coding application that searches one, calls for the latest-generation `voyage-code-4`.